**Download** saves a copy of a custom skill you created or uploaded in Claude. Click the skill in your skills list to view its details, click the "..." button next to the toggle, and select "Download." The option matters before an account migration: custom skills don't move when a personal account migrates to a Team or Enterprise organization, so save the ones you want to keep first.